**Stopping Claude Desktop from fetching updates**

Administrators who need devices to stay in step with programs preinstalled on SSH hosts can stop Claude Desktop from updating itself and hand out releases on their own. During the hold, even security fixes arrive only through that distribution. The controlling key shares a profile or policy with all other app-behavior keys in use, for instance `claudeCodeProcessWrapperEnabled` or a proxy key, and is repeated in the bootstrap server or Enterprise Admin Console where one is used. That key is `disableAutoUpdates`, with the value `true`.